# Design note: a shared Claude Code setup through `settings.json`

**Goal.** Every developer who works in the repository should get the same Claude Code extensions without repeating the setup by hand.

**Building blocks.** An MCP server links Claude Code to an existing tool, which allows Claude to do things such as search Slack, run BigQuery or fetch Sentry logs. A plugin is a bundle that can contain LSPs (available for every major language), MCPs, skills, agents and custom hooks.

**Decision 1: declare MCP servers in settings.** Claude Code accepts servers through the `claude mcp add` command or the `"mcpServers"` block in `settings.json`. We use the block, because the file is checked into git.

**Decision 2: run an internal plugin marketplace.** Plugins can come from the official Anthropic plugin marketplace, or an organization can stand up its own. We will host our team's plugins internally and commit the marketplace reference to `settings.json`, which auto-adds the marketplace for every developer. Developers run `/plugin` to get started. Community plugins are not reviewed or sanctioned by Anthropic, so in a managed environment developers check with the administrator before installing one.

**Decision 3: share spinner verbs.** Spinner verbs are a small personalization in Claude Code. A developer can ask Claude to customize them, either adding to the default list or replacing it. Committing `settings.json` to source control shares those verbs with the whole team.

| Item in `settings.json` | Effect for the team |
| --- | --- |
| `"mcpServers"` block | Connections to tools |
| Marketplace reference | Internal marketplace auto-added |
| Spinner verbs | Same custom verbs for everyone |